**AWS Startup Advisor only handles migrations off Heroku, correct?**

No, Heroku is one of four starting points. The Claude marketplace listing for the AWS Startup Advisor plugin says it can migrate you from Azure, Google Cloud, Heroku or Render. A startup running on Render or Azure is therefore within the stated scope, the same as one running on Heroku or Google Cloud. The listing presents migration as one of several things the plugin can do after recommending the smallest architecture that fits your stage, credits and team, alongside scaffolding that architecture.